The Binder Gauntlet developability reference, part of Anthropic's binder design skill in anthropics/life-sciences, lists two chemical liabilities centred on Asn and Asp. For Asn deamidation the motifs are N-G, N-S, N-T, N-N and N-H, ranked NG ≫ NS > NT/NN, and flexible, exposed loops deamidate fastest. For Asp isomerisation, which forms iso-Asp, the motifs are D-G (highest), D-S, D-T and D-D, and the same exposure logic applies. The skill's bundled script counts only the two commonest isomerisation motifs, D-G and D-S.